**Having the server judge each tool call in Claude Managed Agents**

Claude Managed Agents can leave the decision about each tool call to a server-side evaluation, as an alternative to running every call or asking about every call. You choose the scope: a whole toolset through `default_config`, a single tool through its `configs` entry, or a custom tool that your application runs. The built-in agent toolset and MCP toolsets (`mcp_toolset`) both support it. The setting is the `auto` policy, placed in `permission_policy`:

```json
{
  "type": "agent_toolset_20260401",
  "default_config": { "permission_policy": { "type": "auto" } }
}
```